**Automatic updates to Anthropic's software**

So that users have access to the latest version of its software, Anthropic may offer automatic updates. The company spelled this out when it clarified its terms on the subject in the Consumer Terms of Service update effective April 15, 2024. Anthropic's summary listed the item as one of four key changes, under the heading "Software updates."